`ListenersManager`, in the TypeScript email-agent demo of Anthropic's claude-agent-sdk-demos repository, registers a listener file only under two conditions: the module exports both `config` and `handler`, and `config.enabled` is true.

```typescript
if (module.config && module.handler) {
  if (module.config.enabled) {
    this.listeners.set(module.config.id, {
      config: module.config,
      handler: module.handler
    });
  } else {
    console.log(`Skipped disabled listener: ${module.config.id}`);
  }
}
```

Because a disabled listener is never added to the map, `getAllListeners()` omits it and `getListener(id)` does not find it.